**Q: My old Sonnet code sets a thinking budget and tweaks the sampling parameters. Will it run unchanged on Claude Sonnet 5?**

It won't. Claude Sonnet 5, an earlier Sonnet with near-Opus quality on coding and agentic work, removes manual `budget_tokens`. Adaptive thinking is on by default, so a request that omits `thinking` runs adaptive. Non-default sampling parameters are rejected, and on API version `2026-10-21` any value is rejected, so leave those parameters out of the request. The setting you can still adjust is `effort`, which on Claude Sonnet 5 supports five levels: `low`, `medium`, `high`, `xhigh` and `max`.